**Skipping the primary thread when picking one to watch**

Listing a Claude Managed Agents (beta) session's threads returns the primary thread alongside its children, so code that wants a subagent has to exclude the primary one. Only the primary thread lacks a parent. A short Python SDK expression keeps the first thread that has one:

```python
next(thread for thread in client.beta.sessions.threads.list(session.id) if thread.parent_thread_id is not None)
```

The deciding field is `parent_thread_id`, which is non-null on child threads and null on the primary.